A restaurant group's operations director wonders why anyone would fuss over whether a proposed catering coordinator is paid as staff or as a freelancer. If her Role is configured as Non-lawyer, the `worker-classification` skill in Anthropic's claude-for-legal employment-legal plugin tells her why before Claude gives any final recommendation. The text shown at its gate, the checkpoint ahead of that recommendation, reads in part: "misclassification exposes the company to back wages, taxes, benefits, penalties, and private-action risk, and in several states is strict-liability."

Misclassification here means labelling the worker one way, such as independent contractor, when the facts support another, such as employee. The skill lists five exposures and adds that several states impose strict liability, without naming them. The warning leads directly into asking whether an attorney has reviewed the call.